**Near-identical file names count as a conflict**

`Setup.md` next to `setup.md`, or `notes` next to `notes.`, stops a plugin upload, as do two paths that match once Unicode normalization or trailing spaces are ignored. This collision check is one of the file and path rules of the Plugins API for Claude Enterprise organizations. The others reject paths that are not relative, paths containing `..`, and characters outside letters, digits, spaces and `_ . - / ( ) ,`. They also reject any file below a top-level `bin/` directory, so executables need another home.